The two limit messages that claude.ai shows for Claude Enterprise MCP tunnels refer to different scopes. "Limit of 2 certificates reached" concerns one tunnel, which already has 2 unrevoked certificate authority (CA) certificates, and setup can also fail at that limit. "Limit of 10 tunnels reached" concerns the organization, which has 10 tunnels that aren't archived. Each research preview tunnel in claude.ai counts toward those 10.